Vertiso Memory, a memory plugin for AI agents in the Claude marketplace, names 14 tools in its listing. In alphabetical order they are:

```
archive_memory
forget
get_memory
goodbye
handoff
handoff_resume
hello
list_recent
recall
remember
search
unarchive_memory
update_memory
whoami
```

The listing explains four of them individually: `remember` captures a durable fact, `recall` gives synthesized answers from hybrid search, `search` does a ranked hybrid record lookup, and `get_memory` inspects specific memories.